After a reply in chat, between tasks in Cowork, and once Claude has finished responding in Claude Code: these are the three moments when a member of a Claude Enterprise organization may be shown a short survey card. Each one is a natural pause in the member's work. The cards belong to in-app surveys, the generally available Claude Enterprise feature that asks a team how Claude is helping.